An application that reached Claude on Bedrock without ever setting an AWS region was relying on a fallback that version 1.x of the `anthropic` Python SDK has dropped. Earlier 0.x releases warned about the missing setting and picked `us-east-1`. The region is now mandatory, so such an application stops at the line that builds its client, with a `ValueError` coming from `AnthropicBedrock()` or `AsyncAnthropicBedrock()`.

```python
client = AnthropicBedrock()  # ValueError on 1.x if no source supplies a region
```